**I'm writing retry logic for Claude compaction. Which stop reasons are worth resending, and with what tweak?**

When an on-demand compaction request (beta `compact-2026-09-04`) yields no summary, the response's `stop_reason` is whatever the summarization call ended with. Three values point to a specific fix:

- `"max_tokens"`: the summary got cut off. Raise `max_tokens` and resend.
- `"model_context_window_exceeded"`: the summarization prompt had no room. Shorten `instructions`, your custom summary prompt, or send fewer messages.
- `"tool_use"`: the model called a tool where it should have written the summary. Resend with `instructions` that tell it not to call tools.

All three arrive from the Claude API as a 200 with empty `content`, and the call is billed. Continuing without a summary and compacting later is also allowed.